**Q: My company has never had an organization on the Claude API; we only use Claude inside a vendor's tool. Can we still apply from the vendor's link, and what do I click?**

Yes, you can create the organization along the way. The link opens Anthropic's Verification Portal, and the sequence is:

1. Sign in to your company's organization, or create one and select **Company or organization**. An individual account can't apply.
2. Click **Link profile**, which connects the organization to your user profile at the vendor.
3. Among the programs offered, open **Enterprise Frontier Safeguards** (in beta) and begin the application.
4. Follow the prompts. If the form asks how you're applying, pick **From a platform's link**. The portal calls your vendor a platform or partner.